**Q: Can I change the point at which Claude Code's MCP tool search switches itself on?**

Yes. Claude Code 2.1.9 added the `auto:N` syntax for configuring the MCP tool search auto-enable threshold. N is a percentage of the context window and ranges from 0 to 100, so `auto:20` expresses a threshold of 20% of the context window.

MCP tool search defers MCP tool descriptions so that they are discovered via the MCPSearch tool instead of being loaded upfront. When version 2.1.7 enabled its auto mode by default, deferral began once descriptions exceeded 10% of the context window. The `auto:N` syntax made that threshold configurable.